**Worked example: three attempts at opening a thread preview stream over HTTP**

A developer wants live text from one thread of a Claude Managed Agents session. Event deltas, the incremental previews of a reply, are in beta on every model.

**Attempt 1 returns 404.**

```
GET /v1/sessions/{session_id}/threads/{thread_id}/stream?event_deltas%5B%5D=agent.message
```

A 404 has three possible causes: a bad path, a bad ID, or a request with no managed-agents beta header at all. The path and IDs check out, but the header was omitted. Thread endpoints exist only for requests inside the beta, so the developer adds the required value, `managed-agents-2026-04-01`.

**Attempt 2 returns 400.** While editing, the developer also tried another event type:

```
...stream?event_deltas%5B%5D=user.message
```

The error names `event_deltas`. That parameter takes just two values, `agent.message` and `agent.thinking`, so the developer restores `agent.message`.

**Attempt 3 connects but shows no previews.** Buffered events arrive, yet neither `event_start` nor `event_delta` does. Two explanations fit this symptom. One is that the connection being read never opted in, since `event_deltas[]` is set per connection rather than per session. Here the URL does carry the parameter, which leaves the other explanation: the turn never touched this thread. The developer lists the threads to see which one ran:

```
GET /v1/sessions/{session_id}/threads
```

Opening the stream for the thread that did the work, with the parameter and header in place, lets later model requests on it be previewed. The `%5B%5D` in these URLs is the percent-encoded form of `[]`; an unencoded URL must be quoted in a shell.